**Worked example: turning a task line into a checkable criterion**

An Outcome in the Claude Managed Agents beta is defined by a `user.define_outcome` event with two texts for two readers. The writer agent reads the `description` to learn what to produce. The grader agent reads the `rubric` to learn how to verify it.

The grader begins in a new context window holding nothing except the rubric and the artifact, and the platform will not advance the loop until it has ruled on each criterion. The wording of each criterion therefore decides what gets checked.

Take item 5 from the Claude Cookbook brief on public DC fast charging.

Description:

```
5. Named-operator economics
```

Rubric:

```
5. Named operator: the GAAP net income or net loss from a specific public charging operator's most recent 10-K or 10-Q, and the citation for it must be the SEC filing itself (sec.gov), not a press release, earnings-call recap, or news article.
```

The rubric adds a metric (GAAP net income or loss), a document type (the latest 10-K or 10-Q), a required host (sec.gov) and a list of rejected substitutes. Each addition is a test the grader can run. The other topics get the same treatment: "Utilization breakeven" becomes a threshold stated as a percentage or in kWh/day, and "Capex range" becomes a dollar range for installed cost per stall or station.

These criteria form the coverage checklist, the first of the rubric's three blocks. The second block is a citation check performed on each `[n]` source entry, and the third prescribes the format of the grader's feedback.